A real-estate search assistant logs token use per buyer question, and the figures look too small. The logger reads only the last reply, although the assistant first looked up a listing and then a neighborhood.

On the Claude API, one assistant turn in a tool loop can cover several requests. Two sequential lookups followed by an answer make three requests, and each has its own `usage`. Measuring the turn means summing `output_tokens` and `thinking_tokens` over all of them. In this Python sketch, `send()` wraps `client.messages.create` and returns the response:

```python
output = thinking = 0
while True:
    response = send()
    output += response.usage.output_tokens
    if details := response.usage.output_tokens_details:
        thinking += details.thinking_tokens
    messages.append({"role": "assistant", "content": response.content})
    if response.stop_reason != "tool_use":
        break
    # run the tools and append their results here
```

Resetting the counters for each buyer question yields one total per turn.